An algebra practice app gives Claude the answer key in its system prompt and says never to state final answers. A product manager suggests showing students the condensed history as "today's study notes."

That history is produced by threshold compaction, the Claude Messages API beta (header `compact-2026-01-12`) that replaces older context with a summary. On Claude Opus 5.6 and Claude Sonnet 5.6, the default summarization prompt handles protected values in three ways. It tells Claude to leave out values that the system prompt or system messages say not to reveal. It keeps the rule guarding each value. It lets the summary include what the user shared, such as a student's own attempts.

These instructions are no guarantee: a summary can still contain confidential values, so it should not be shown to end users. If the app sets its own `instructions`, which replace the default, it should repeat all three rules.